**Q: My workflow feeds lots of chart pictures to Claude Haiku 4.5. I assumed the budget figure the API reports to the model ignores pictures, so the model would overestimate its free space. True?**

That assumption is wrong: image tokens are included. Claude Haiku 4.5 and Claude Sonnet 4.5, the only models with context awareness, get token budgets injected by the Claude API so they can track their remaining context window. The total arrives in the system prompt, and an update follows each tool call:

```xml
<system_warning>Token usage: 35000/200000; 165000 remaining</system_warning>
```

Those figures account for your chart images along with the text. The API supplies the tags automatically, so you do not send them. Claude Sonnet 4.5 is retired on Anthropic-operated platforms, though partner-operated platforms set their own retirement schedules.